A developer building a grant-finding service watches the lead agent start a helper to research foundations. The call comes back at once with no findings, and he starts to treat it as a failure and plan a retry.

That timing is normal for a Claude Managed Agents multiagent session (beta), in which a coordinator agent delegates to subagents running in their own threads. Spawning a subagent returns immediately. The subagent's report arrives in a later coordinator turn, separate from the spawn.

Threads run in parallel in the same container, so the coordinator can start several researchers, such as one per region, without waiting for each to finish. The coordinator's `system` prompt should ask it to write the final grant list after the reports have come in. The client still creates one session and reads one stream.